**Q: Is there a Python skeleton for repeated tool calls with the Claude API?**

The Claude Academy course "Building with the Claude API" uses this one:

```python
def run_conversation(messages):
    while True:
        response = chat(messages)

        add_assistant_message(messages, response)

        # Pseudo code
        if response isn't asking for a tool:
            break

        tool_result_blocks = run_tools(response)
        add_user_message(messages, tool_result_blocks)

    return messages
```

Here `chat` sends the history to Claude, `run_tools` runs the tools Claude requested, and the two `add_` helpers append messages to the history. The `if` line is pseudo code and won't run as written, so replace it with a real check for a tool request. Once the loop breaks, the function returns the `messages` list.